`sandbox.filesystem.allowManagedReadPathsOnly` is a Claude Code key that only a managed source can set; user and project settings files can't. When it is `true`, the sandbox respects only the `filesystem.allowRead` paths that come from managed settings. It leaves deny rules alone: `denyRead` still merges from all sources.

```json
{
  "sandbox": {
    "filesystem": {
      "allowManagedReadPathsOnly": true
    }
  }
}
```